Omar administers an internal gateway at a publishing house, and it forwards only the request headers he has approved. A colleague's tool reads thread history from Claude Managed Agents, so Omar needs to know which Anthropic-specific headers that call may carry.

The beta List Session Thread Events endpoint in the Claude API, at `GET /v1/sessions/{session_id}/threads/{thread_id}/events`, accepts three headers, and each is optional:

- `anthropic-version` is a string.
- `anthropic-beta` is an array of AnthropicBeta values.
- `anthropic-workspace-id` is a string.

Anthropic's example request to `api.anthropic.com` sends the first two, as `anthropic-version: 2026-10-21` and `anthropic-beta: managed-agents-2026-04-01`, along with an `Authorization: Bearer` header holding the API key. The example for Claude Platform on AWS adds `anthropic-workspace-id`. Omar can put these three names on his list beside the authentication header.